Last week the coaches at a fitness app company opened a Slack channel for a new training program. The nightly job that records Claude's configuration per channel never mentions it, and the developer suspects a bug.

The job may be working correctly. It calls List Slack Channels in the Claude Tag API (beta, for Claude Enterprise organizations only), and those lists contain only channels that are set up. A channel that isn't set up has no stored settings, so it follows its workspace.

To learn what applies in the new channel, the developer first tries a lookup by Slack ID, also trying the Grid's ID if the company uses a Slack Enterprise Grid. When nothing is found, the developer reads the workspace with `include_inherited` set to `true` and records those values for the channel. A missing row therefore means "follows the workspace", not "Claude is off".